**We've just created a service account with the Claude API and now want to attach a workspace to it. How do we do that, and how can we see afterwards which workspaces it has?**

Both tasks use the `/workspaces` path under the service account's ID. A `POST` adds a workspace to the service account, and a `GET` on the same path lists the service account's workspaces:

```
POST /v1/organizations/service_accounts/{service_account_id}/workspaces
GET  /v1/organizations/service_accounts/{service_account_id}/workspaces
```

In the Claude API reference these operations are named Add Workspace To Service Account and List Workspaces For Service Account. Each needs an OAuth access token with the `org:admin` scope, from `ant auth login --scope org:admin` or a workload identity federation rule. Admin API keys are not accepted for either one.